Workloads that were just removed can reappear on their own, which worries an engineer at a parcel-locker operator who is about to erase the keys of a breached link to Claude. One install is synced from Git, and another was created from plain manifests.

For a compromised MCP tunnel in Claude Enterprise, handle whatever can still run before you delete the credentials from the Kubernetes cluster:

- **Argo CD:** Delete the Application if you won't reuse it, because automated sync brings the Deployment back.
- **`kubectl apply`:** Delete the resources in this install's manifests from the cluster.

If the tunnel's banner said "This is a beta tunnel," its Helm values aren't reused. Once nothing is left to run, move on to deleting the install's Secrets, working in its own cluster context and under its own name.